Priya leads a small team that has just been asked to add Zoom features to an internal tool, and she wants working example code from Zoom itself before anyone starts writing. Her team already uses the Zoom plugin for Claude, which lives at `partner-built/zoom-plugin` in Anthropic's `knowledge-work-plugins` GitHub repository and helps plan, build and debug Zoom integrations.

The plugin carries a reference file for this purpose: `skills/general/references/community-repos.md`. It is a curated list of official Zoom sample repositories, all hosted under `github.com/zoom`. The entries are grouped by product or SDK, with headings that include Meeting SDK, Video SDK, REST API and Webhooks, and each row gives a repository link and a short description. Priya can find the heading for the Zoom product she needs and open the matching repository directly.